**What is `ANTHROPIC_MODEL` for in Claude Code?**

*Found it in a teammate's shell profile. Is that just an old spelling of `ANTHROPIC_DEFAULT_MODEL`?*

No, Claude Code reads them as two separate environment variables. `ANTHROPIC_MODEL` gives the name of the model setting to use. You set it like any other Claude Code variable, for example in the shell before launching:

```bash
export ANTHROPIC_MODEL="<model-setting-name>"
claude
```

`ANTHROPIC_DEFAULT_MODEL`, by contrast, is the model that new sessions start on by default, and it requires Claude Code v2.1.236 or later.

An `export` typed at the prompt lasts for that terminal session. Your teammate's copy sits in a shell profile file, so it is set for every session. Placing `ANTHROPIC_MODEL` under the `env` key of a `settings.json` file applies it no matter how `claude` was launched.